Up to 29 days is how long Anthropic holds batched Claude prompts and responses, in a location other than the customer's own bucket, so batches don't qualify for Zero Data Retention. No Transcript (a readable copy of prompt and response) exists for them either, leaving the customer's reviewers unable to review those requests. These two limits apply to organizations that are able to use the Batch API in a workspace on Enterprise Frontier Safeguards (EFS), which is in beta.